A platform engineer at a logistics company has inherited cloud definitions written in several formats, and she wants Claude's help to move them to one tool and keep that tool running day to day. The Pulumi plugin, listed in the Claude plugin marketplace, is aimed at this kind of work. Its purpose is building cloud infrastructure with Pulumi.

The plugin's listing describes four areas that its skills cover: writing infrastructure as code (cloud resources defined in program files), troubleshooting deployments, managing secrets, and migrating from other tools. The migration sources it names are Terraform, CloudFormation, AWS CDK and Azure ARM. If her inherited definitions are in those formats, they match what the plugin describes. She would install it from its marketplace page with the "Add to Claude" button.